**Can I hook Claude up to New Relic and just ask it what's going on in production?**

Yes. The Claude marketplace lists a New Relic connector that links Claude to your New Relic account. Its stated purpose is to let you query observability data, triage incidents and analyze telemetry from inside Claude. Once it is connected, you investigate your production systems in plain English, and Claude works from your live observability data in New Relic. An on-call engineer, for example, could describe a problem in ordinary words and have Claude look through the New Relic data that relates to it.